Wedia, a digital asset management provider, chose Anthropic for privacy reasons, according to its CTO Olivier Grenet: "We partnered with Anthropic because privacy is paramount to us and our clients." He said another LLM (large language model) provider had told Wedia that images would remain private, but the communication was vague, so Wedia couldn't assure customers that their data was secure. Grenet credited "Anthropic and Amazon Bedrock's privacy-centric architecture and transparent approach" with letting Wedia trust that there are no data leaks and communicate that trust to clients.